**Where `agent_name` and `agent_email` come from**

The name and email on a TRES plugin feedback record come from the user's git configuration. The first output line of the following command fills `agent_name`, and the second fills `agent_email`:

```bash
git config user.name && git config user.email
```

On a machine without git, the system username stands in for the name and no email is recorded. This rule belongs to `tres-request-skill-update`, a skill in the TRES Finance plugin for Claude Code.